Midway through a long refactoring session, Chen notices that two numbers disagree. The percentage in her bottom bar is lower than what she gets by typing `/context` in Claude Code, and she suspects a bug in her script.

The two displays count differently. The Claude Code status line, the bar filled by her script, reports the counts from the last API response. The `/context` command adds an estimate for messages added since that response, so it can read higher until the next response arrives.

For the simplest accurate context state in a status line, Chen should read the `used_percentage` field under `context_window` in the JSON her script receives on stdin:

```bash
input=$(cat)
echo "$input" | jq -r '.context_window.used_percentage // 0'
```

The `// 0` fallback covers the time before the first API response completes, when fields may be `null`.